Mapping old IDs to new ones after claude.ai projects are upgraded from classic to the new projects experience can't be done by reading a field, because none connects the two. Each upgraded ID has to be found separately before it is used with the beta project tag endpoints. The spend CSV export, the Claude Enterprise Analytics API, and the Compliance API are options. So is copying the text that follows `/project/`, up to any question mark, in the upgraded project's claude.ai URL.